**A teammate handed me a huge spreadsheet in Claude Sheets and I honestly have no idea where to start. Can Claude help me find my way around it?**

It can, through a feature called walkthroughs. In Claude Sheets, the spreadsheet feature that you, your team and Claude can edit together, a walkthrough is a step-by-step tour of a large sheet given by Claude. That fits your situation, where someone else built the sheet and you need to get oriented in it. Walkthroughs were one of four features Anthropic listed as newly usable when it announced that Claude Sheets had become generally available.